The platform entry named simply Amazon Bedrock is distinct from Amazon Bedrock (`bedrock-runtime`), and it covers three models for per-message effort: Claude Fable 5.1, Claude Mythos 5.1 and Claude Opus 5.5. Support is in beta and applies to the Messages API. Per-message effort means adding a `system` message with a new `output_config.effort` so that later turns of the conversation run at a different level. No Claude Sonnet or Claude Haiku model appears in this entry.